An upgrade from Sonnet 4.6 to Sonnet 5 can turn a merely deprecated setting into a rejected request. The same happens between Opus 4.6 and Opus 4.7: what was deprecated on the 4.6 models is removed from Opus 4.7+ and Sonnet 5+, as well as from Fable / Mythos 5, 5.1 and 5.2, and sending it there yields a 400. The setting is `budget_tokens`, found in Anthropic Ruby SDK code as `thinking: { type: "enabled", budget_tokens: N }`. Adaptive thinking replaces it.